**Pre-building the grader's LibreOffice image**

To make sure the grader's render image is already built, Claude hands the Docker build to a subagent at the earliest possible moment. That instruction appears in the CLAUDE.md file of the Eval-Driven Agent Development workshop, part of the GitHub repository anthropics/cwc-workshops. The subagent runs:

```bash
docker build -t cwc-pptx-render .
```

The result is a containerized LibreOffice that the grader relies on, tagged with the name `cwc-pptx-render`.